The Setup window of Claude Desktop gained a reminder in v20.3155.1 (2026-12-24) for third-party (3P) deployments: administrators should check their organization's own Google OAuth client. The release explained that Google refuses clients that aren't marked for AI agents, and that people then can't sign in to the organization's Google connectors. The fix is to mark the client in the Google Cloud console.